**Q: Someone on my team says only the 5.x Sonnets can take a million tokens of context, so Claude Sonnet 4.6 must be capped lower. Right?**

No. Claude Sonnet 4.6 has a 1M-token context window, so it can accept very long inputs, and it can produce up to 128K output tokens. It is a previous-generation Sonnet, while Claude Sonnet 5.6 (`claude-sonnet-5-6`) is the current model in that line. For reasoning before it answers, Claude Sonnet 4.6 supports adaptive thinking, and that is the recommended thinking mode for this model. If your teammate wants live confirmation, the Models API reports a model's context window as `max_input_tokens` and its output limit as `max_tokens`.